**Our shared client wrapper adds `top_p` and `top_k` to every request. I expect newer Claude models just ignore settings they don't use, so is it safe to leave those in for Claude Opus 4.8?**

No, they weren't ignored. At its May 28, 2026 launch, Claude Opus 4.8 returned a 400 error when any of three sampling parameters was set to a non-default value: `temperature`, `top_p`, or `top_k`. Claude Opus 4.7 behaved the same way, so the restriction wasn't new to Claude Opus 4.8.

Change the wrapper so that it doesn't send custom values for those three fields when the model is `claude-opus-4-8` or `claude-opus-4-7`. One non-default value among the three was enough to fail the request.